# Checklist: Documented Constraints on an Anthropic Federation Rule

A federation rule lets an external OIDC identity exchange a verified JWT (JSON Web Token) for an Anthropic OAuth access token scoped to one workspace. When a rule does not behave as expected, four documented constraints can be checked against the `anthropic_federation_rule` data source of the Anthropic Terraform provider, which is in public beta.

**Archival.** An archived rule rejects token exchange, and the sign of archival is a value in `archived_at`. `archived_by_actor_id` gives the actor that archived it as a tagged ID starting with `user_` or `svac_`. For other changes, `updated_at` and `updated_by_actor_id` record the last update, while `created_at` and `created_by_actor_id` record the creation.

**Workspace membership.** If the rule is enabled through `workspace_ids` or `applies_to_all_workspaces`, the target service account has to be a member of the workspace that the token is scoped to. Membership of the default workspace is implicit. A rule that carries only the legacy `workspace_id` binding does not enforce membership.

**Audience.** An omitted `match.audience` still leaves an audience check in force: the JWT's `aud` claim must equal the audience that Anthropic expects for the issuer. A value in `match.audience` overrides that default and must match `aud` exactly. When `aud` is an array, a match on any element is enough.

**Condition.** `match.condition` is a CEL (Common Expression Language) expression meant for logic that the structural match fields can't express. It must produce a boolean, and `claims` is the only variable available to it. An expression that is constantly true, `true` being the documented case, is rejected with a 400 error.